**Accepted values of `oversized_image`**

`oversized_image` lives in the `transformations` object of an image content block in a Claude Messages request, and it takes one of two strings. With `"error"`, a request is rejected if that image would have to be resized. With `"downsize"`, Claude scales the image down to the model's limits automatically. Omitting the field has the same effect as `"downsize"`. This block spells out the default:

```json
{
  "type": "image",
  "source": { "type": "base64", "media_type": "image/png", "data": "..." },
  "transformations": { "oversized_image": "downsize" }
}
```